A returning member of a climbing-gym booking site signs in with Claude for the second time. The site asked for offline access on both occasions, so its server now holds an older long-lived token and a fresh one, and the developer wonders which to keep.

Keep the fresh one. In Sign in with Claude (beta), that credential is the `refresh_token`, which lets the app get a new ID token without sending the user back to Claude. It is added to the response of Step 3, where the back end sends the authorization code and code verifier to `auth.claude.com`. Hold on to it while Step 4 validates the ID token. In Step 5, where the account is created or linked, store it with the user's `sub` claim in place of any earlier refresh token.

This applies when **Offline access** is on in the app's **Permissions** tab and `scope` includes `offline_access`.